Priya, an associate at a growth equity fund, spends the first days of every new deal the same way. She copies figures out of research platforms, wires up a blank spreadsheet and reformats it to the firm's standards. That kind of work can occupy an analyst for days.

The Claude app can produce the investment analysis as a working Excel financial model. Priya connects the research platforms her firm uses, then gives Claude the deal parameters, such as the stake size and the entry and exit multiples. Claude pulls data from those connected sources and generates a model based on her parameters.

Her job shifts from construction to review. She opens the file in Excel, checks the assumptions and edits them directly. The formulas are intact, so she adjusts a working model instead of building one from scratch.